**Hard ceiling and soft request: two advisor length controls**

`max_tokens` on the advisor tool definition is a hard ceiling, and it suits cases that need a guaranteed bound on cost or latency. The prompt-based approach, a user-message line asking the advisor model to be brief, is a soft request that biases toward brevity without risking a mid-thought cut. The two can also be used together. Both control advice length in the advisor tool (`advisor_20260301`, Claude Messages API beta), where an executor model consults a stronger model during generation.